**Claude in Chrome and the organization's admin setting**

Claude in Chrome, as used from Claude Code, was changed in Claude Code 2.1.260 (September 3, 2026) to follow the organization's Claude in Chrome admin setting. When an admin turned that setting off, three things became unavailable in Claude Code: the `--chrome` flag, the `/chrome` command and the browser tools.